An assistant may need to handle a single tool call per turn while still answering some messages with text alone. The Claude API describes this mode as "at most one tool call": a response either calls one tool or calls none and answers in plain text. To get it, keep the `tool_choice` type at its default, `auto`, and set `disable_parallel_tool_use` to `true` within the same object:

```json
{"type": "auto", "disable_parallel_tool_use": true}
```

The limit applies to each response separately.